Suppose an application calls the Claude API and its client times out partway through a request that was on track to succeed. The organization pays for that request, and the same is true if the client disconnects midway. Had the request failed, there would have been no charge. Both outcomes follow from the Claude API billing rule for Claude Console accounts: successful calls and completed tasks are billed, failures are not, and an interrupted request that was headed for success counts as billable.